**Q: What exactly is the "eligibility list" Anthropic gives platforms for ZDR, and can I drop it in our shared company drive?**

The list helps a platform building on Claude check which of its own customers (end customers) are eligible for zero data retention (ZDR). Anthropic releases it in versions. Every version is a single, complete CSV file, and each has an ID beginning with `elst_`, such as `elst_011CZkZEw1jJdr7oATSiWoB2`.

A company-wide drive is the wrong home for it. Your Agreement with Anthropic makes the list confidential. Its only permitted use is checking eligibility, and inside your organization it should reach only the people who need to see it to do that checking.